**The default list from `user_preferences`**

Sent without query parameters, `GET /v1/compliance/organizations/{org_uuid}/user_preferences` (Claude Compliance API, beta, Claude Enterprise organizations only) returns page one of its default list. A member qualifies by having set `conversation_preferences`, `cowork_global_instructions` or both. Members whose instructions the endpoint withholds, for example after starting fresh in a domain claim, are left out. One filled value is enough, so the other can be `null`:

```json
{
  "user": {
    "id": "user_01WxYzAbCdEfGhJkMnPqRsTu",
    "email_address": "priya@example.com"
  },
  "conversation_preferences": "Keep answers brief and cite sources.",
  "cowork_global_instructions": null
}
```